A game studio's narrative engineer, Tomás, generates dialogue for a horror title. He has two backup models in mind for when his main model declines a scene for policy reasons, and he prefers one of them. He needs to know whether he can control which backup is asked first.

He can, by position. In the Claude API's beta Messages API, the `fallbacks` parameter of a `/v1/messages` request can hold an array of substitute models that the server retries on, and the entries are tried in order. If the requested model declines, the first entry is tried; if the first entry's model also declines, the second is tried, and so on down the list.

Tomás therefore puts his preferred backup first (the model names here are placeholders):

```json
"fallbacks": [
  { "model": "<preferred substitute>" },
  { "model": "<second substitute>" }
]
```